Imagine a Python program that needs a Claude model with adaptive thinking and a context window of 200,000 tokens or more. It can build the shortlist from live Models API data. Adaptive thinking is flagged at `capabilities.thinking.types.adaptive.supported`, and the context window is `max_input_tokens`. Testing both on each model yielded by `client.models.list()` in the Anthropic Python SDK, after guarding against a `None` value for `capabilities`, keeps only the matches:

```python
candidates = [m for m in client.models.list()
              if m.capabilities and m.capabilities.thinking.types.adaptive.supported
              and (m.max_input_tokens or 0) >= 200_000]
```